# The summary and the signature: two records of Claude's reasoning

Set the thinking `display` option of the Claude API to `"summarized"`, and each thinking block carries two records of the same reasoning. One is for people to read. The other is for the API.

## The readable record

The `thinking` field contains a summary that keeps the key ideas; it is not the raw thinking. A separate model writes it, and the model that did the thinking never receives it. The summary's length is a poor guide to usage, because output tokens count the full thinking.

Delivery depends on the model. Some models stream the summary while Claude thinks, and others deliver it once the reasoning has ended; Claude Opus 5.6 and Claude Sonnet 5.6 are in the second group. Detail can also vary within one summary: with Claude Opus 4.6, Claude Sonnet 4.6, Claude Opus 4.5 and Claude Haiku 4.5, the opening lines are more detailed than those that follow.

## The encrypted record

The `signature` field contains the complete thinking, encrypted. It does two jobs when the block comes back in a later request. It lets the API confirm that Claude wrote the block, and it lets the API restore the reasoning.

Three properties matter to an application:

- **Opaque.** Code should not parse the signature, and it should not rely on its length.
- **Independent of `display`.** The signature is the same whichever `display` value the request chose.
- **Portable, with one limit.** Signatures work across platforms, such as the Claude API, Amazon Bedrock and Microsoft Foundry. Blocks from some models, however, work only in the account that produced them or in an account linked to it.